**We're a HIPAA-ready organization. Are we locked into our mobile app setting, and would changing it alter our BAA?**

You aren't locked in. In a HIPAA-ready Claude organization, the Mobile app restriction setting can be changed by Owners, Primary Owners, and users in custom roles with Owner access. That matters if you first enabled HIPAA starting December 2, 2026, because those organizations begin at Block all mobile apps.

As for the BAA, changing this setting has no effect on which features the agreement covers. Moving to No restriction lets members use the Claude Mobile apps with their work account, but your BAA's feature coverage stays what it was.